To show what a good first onboarding session looks like, Anthropic wrote sample conversations between Claude and fictional small business owners and paired them with checkbox lists of pass criteria. These cover the smb-onboard skill, which sets up a new user of the Small Business plugin. They are kept in the knowledge-work-plugins GitHub repository at the path `small-business/skills/smb-onboard/reference/examples/happy-path.md`.